**Matching everyday file jobs to editor commands**

Showing Claude what a file holds corresponds to the `view` command, for which the application reads the file and returns its contents. Swapping a buggy line for a corrected one is `str_replace`. Producing a new file, such as `test_primes.py`, is `create`. Adding a module docstring at a chosen position is `insert`. A function that handles calls needs one case for each of the four, selected by the `command` value. Together they form the command set of `str_replace_based_edit_tool`, the Claude API text editor tool.